**Q: My plugin reviews git history, but each eval run starts in an empty folder. How can I set up a repo and some sample files before Claude begins?**

Use `context.scaffold_script`, a field that exists only in the `case.yaml` of a Claude Code plugin eval case (v2.1.269 or later). It names a Bash script in the case directory, which runs in the empty workspace before Claude starts and can create fixture files or a git repository.

The script is opt-in: it runs only when you pass `--scaffold` to `claude plugin eval`. It gets a minimal environment and 120 seconds, and a non-zero exit fails the run. It can't supply Claude Code configuration, since a `.claude/` directory, `CLAUDE.md`, or `.mcp.json` that it writes won't load.

```yaml
schema_version: "1.1"
name: review-history
context:
  scaffold_script: setup.sh
```